To read or locate meeting content, Claude has tools named after what they retrieve. Transcripts appear in two names, `fireflies_get_transcript` and `fireflies_get_transcripts`; summaries in `fireflies_get_summary`; active meetings in `fireflies_get_active_meetings`; analytics in `fireflies_get_analytics`; and soundbites in `fireflies_get_soundbites`. Alongside them sit `fireflies_search` and `fireflies_fetch`. These tools belong to the Fireflies connector in the Claude marketplace.